**`file.id`, `file.filename` and `file.downloadable`**

`file.id` is the value to save an agent output under when you download from a self-hosted Claude Managed Agents server with the Python SDK, because `file.filename` can repeat within a session. `file.downloadable` handles the other quirk of the preview Files API list: it also returns your own uploads, and those can't be downloaded.

```python
betas = ["managed-agents-2026-04-01", "self-hosted-files-2026-12-09"]
for file in client.beta.files.list(scope_id=session_id, betas=betas):
    if file.downloadable:
        print(file.filename, file.id)
```